**Refusing a session when the settings fetch fails**

To keep a Claude Desktop SSH session from starting when Claude Code fails to fetch your server-managed settings, add this to the managed settings on the remote machine:

```json
{
  "forceRemoteSettingsRefresh": true
}
```

Order matters on a machine that requires a proxy: configure it for Claude Code first, because otherwise `forceRemoteSettingsRefresh` leaves no session able to start. Terminal runs of Claude Code on the machine fall under the key too, while credentials that don't fetch your settings remain a way for sessions to begin.